**A first Python session with organization webhook endpoints**

You have an Admin API key in `ANTHROPIC_API_KEY`, and your organization has organization webhooks turned on (beta, Claude API). Start by looking at what is registered:

```python
import anthropic

client = anthropic.Anthropic()

endpoints = client.beta.organization.webhooks.list()

for endpoint in endpoints:
    print(f"{endpoint.id}: {endpoint.url} ({endpoint.state})")
```

No output means there are no endpoints yet, and the underlying response was `{"data": [], "has_more": false}`. In a busier organization, one list response holds up to 20 endpoints, or up to 100 if you raise `limit`. A `has_more` of `true` signals another page, which you fetch by passing `last_id` from the response as `after_id`.

Next, register an endpoint:

```python
endpoint = client.beta.organization.webhooks.create(
    url="https://example.com/anthropic-webhooks",
    name="Enforcement actions",
    enabled_events=[
        "user_profile.enforcement_action_opened",
        "user_profile.enforcement_action_resolved",
    ],
)

print(endpoint.id)
```

This endpoint won't receive anything, since Anthropic doesn't send those two user profile events. For live traffic, put other types in `enabled_events`, for instance `external_key.failed` and `external_key.recovered`.

The create response returns the endpoint's fields plus `signing_secret`, the value your receiver uses to verify signatures. Later list and get responses leave it out. If you lose it, call `POST /v1/organizations/webhooks/{webhook_endpoint_id}/regenerate_signing_secret`. The previous secret becomes invalid immediately, and all later deliveries use the replacement, retries of earlier events included, so the receiver needs the new value without delay.